**Decision Guide: Conditional Instructions for Safety Assessments**

Several instructions in Section 8.2, Safety and Other Assessments, depend on how a trial is designed. They come from the FDA clinical protocol template for Phase 2 and 3 trials that ships with the clinical-trial-protocol skill in the anthropics/healthcare GitHub repository.

**Are vital signs needed?** The template advises careful thought about which vital signs, if any, to measure, so that only essential data are collected. Temperature, pulse, respirations and blood pressure are its examples. Add any specific instructions for collecting and interpreting those chosen.

**Would a targeted physical examination be appropriate?** If so, discuss what constitutes one. Examples of examination content are height and weight, organ systems, motor or vision assessment, and other functional abilities.

**Where will electrocardiograms (EKGs) be read?** In either case, say whether the EKG is for screening purposes only, and give collection and interpretation instructions such as time points relative to dosing. For a central laboratory, summarize collection, transmission and archiving in the protocol and outline them further in the MOP, the study's companion document for detailed procedures. For local reading, state how the EKGs are handled, whether they are digital or paper, and how local review proceeds.

**Is CLIA compliance required?** Address compliance with the Clinical Laboratory Improvement Amendments (CLIA) of 1988. If it is not required, explain briefly why. Also say whether laboratory tests such as diagnostics are commercially available or under concurrent development.

**Will existing medical records be used?** If an individual's medical chart or diagnostic results from regular care feed screening or trial data collection, Health Insurance Portability and Accountability Act (HIPAA) rules, other relevant federal or state laws, and local institutional requirements should be followed, as applicable. The protocol then notes which information comes from review of existing data.